If you take Anthropic courses through your company, the address you learn at tells you whether to act before early December. A company setup on anthropic.skilljar.com, the old course site, means importing your history into Claude Academy yourself before it closes, and asking the person who runs your training program about any other arrangements there. The closure leaves untouched the separate training site for companies in Anthropic's partner program, which is anthropic-partners.skilljar.com.